Tomás writes a prompt that produces short science explanations for a children's learning app. Some outputs run too long, some contain words his editor has banned, and some are too hard to read. He has been checking each one by eye.

These checks suit a code grader, one of the grading approaches in Claude Academy's course on Claude with Google Cloud's Vertex AI. A code grader evaluates model output with custom code and can implement any programmatic check. Common uses include:

- checking output length
- verifying that the output does or doesn't contain certain words
- validating JSON, Python or regex syntax
- computing readability scores to ensure an appropriate reading level

Tomás can write one check for length, one for the banned words and one for readability. If the app later needs JSON output, syntax validation is also a code grader's job.